Release notes for an open-source photo editor start life as a long changelog file. The maintainer wants Claude to condense that file, and her current workaround is a small helper script that reads the changelog, escapes it, and splices it into a JSON body for `curl`. The helper breaks whenever the changelog contains an unexpected character.

She can retire the helper by switching to `ant`, Anthropic's command-line tool for the Claude API. In `ant`, an `@path` reference, meaning an at sign followed by a file's path, inlines the contents of that file into a string field of the request. She points the reference at the changelog in the field where the text belongs, and the CLI places the file's contents there when it builds the request body. This file inlining is one of the conveniences that `ant` has over `curl`.